**In C#, do I still have to null out the API key when I copy an Anthropic client to use a token? And what does the copy keep?**

You can drop that line on the Anthropic C# SDK v13 (API version `2026-10-21`). `WithOptions` takes a modifier and produces a copy of the client, and any credential you pass in that modifier replaces the existing one regardless of kind. Setting `AuthToken = token` is enough to move from a key to a token, without `ApiKey = null` beside it.

If the modifier passes no credential, the copy retains the original client's credential, `BaseUrl` and `ExtraHeaders`. That holds even when the modifier returns a new `ClientOptions` object.

The cloud platform clients, such as `AnthropicAwsClient`, are an exception: their v13-dependent releases ignore an `ApiKey` or `AuthToken` set through `WithOptions`.